# Worked example: files in and out of fakechat

fakechat is a Claude Code plugin that connects a browser page to a Claude Code session for testing. This example follows one file into the session and another back out.

**Opening the page.** A developer has fakechat running. At startup the server printed `fakechat: http://localhost:8787` to stderr, and she opens that address. She has not set `FAKECHAT_PORT`, which is the setting that changes the port.

**Inbound.** She sends a screenshot and asks for a short write-up of it. fakechat saves inbound images and files to `~/.claude/channels/fakechat/inbox/`, and the notification includes the path, so the session is told where the screenshot was saved.

**Outbound.** The assistant answers through `reply`, the tool that sends to the UI. Its inputs are:

| Input | Optional? | Content |
| --- | --- | --- |
| `text` | No | The message text |
| `reply_to` | Yes | A message ID |
| `files` | Yes | An absolute path, 50MB |

Here `text` carries a summary, `reply_to` carries the ID of her message, and `files` carries the absolute path of the write-up. fakechat copies the outbound file to `outbox/` and serves it over HTTP. In the browser the attachment appears under the text in the form `[filename]`.

**A correction.** Suppose the summary contains a typo. The plugin's only other tool, `edit_message`, edits a previously sent message in place, so the fix can go into the existing message.